Sales reps use a trade-show prep agent that usually profiles four or five exhibitors, a job it shares among copies of itself. Now a rep asks for notes on all two hundred booths, and the agent's instructions say nothing about jobs that large.

For work with many pieces, Claude Managed Agents (beta) provides dynamic workflows, whose runs handle such volume better than a roster of subagents. The basic setup with `{"type": "self"}` as the roster keeps them on through `"workflows": {"type": "enabled"}` in the `multiagent` block. The agent's `system` prompt should therefore state when a run is warranted, for example:

```text
When a request needs dozens of sources read, start a workflow run that reads them in parallel and combines the findings.
```

One exception applies: an agent that answers one question at a time and merely delegates that question's reading to itself uses `workflows: {"type": "disabled"}` and omits this sentence, unless a question spans hundreds of documents.